The inventory bot of a vinyl record shop raises an exception as soon as its stream reports a problem. Later the owner notices that the agent finished the stock summary anyway, and nobody saw it.

With self-hosted Claude Managed Agents, a `session.error` event isn't the end of the turn. The server can retry a model call that failed and go on to complete the work, so the Python loop should report the error and carry on reading:

```python
for event in stream:
    match event.type:
        case "session.error":
            error_message = event.error.message if event.error else "unknown"
            print(f"\n[Error: {error_message}]")
        case "session.status_idle":
            if event.stop_reason.type != "requires_action":
                break
        case "session.status_terminated":
            break
```

The check on `event.error` falls back to "unknown" when there's no error object to read. The loop exits on termination, or on an idle event whose stop reason isn't `requires_action`.